Unlinking on claude.ai is one reason a Sign in with Claude (beta) refresh fails with `invalid_grant`. Users do it in **Settings > Account**, under **External apps you signed in to with Claude**. It ends the sign-in connection, the lasting link between their Claude account and the app, and the app's refresh token for them stops working at once. Other causes give the same error, such as an expired refresh token. The user can link the app again by signing in and approving offline access, which creates a new connection.